# Incident review: a summarizer that failed after a Claude model swap

**What happened.** A nightly job called the Claude Messages API with Claude Haiku 4.5 and extended thinking, the mode in which Claude thinks against a token budget. An engineer changed only the model to Claude Sonnet 5.6, and every call came back as a 400 error. The relevant part of the failing request was:

```json
{
  "model": "claude-sonnet-5-6",
  "thinking": {"type": "enabled", "budget_tokens": 4000}
}
```

**Why the old setup worked.** Claude Haiku 4.5, like Claude Opus 4.5, has thinking off by default and rejects `"adaptive"` with a 400 error. It accepts `"disabled"`, and its only route to thinking is `"enabled"`, where `budget_tokens` is required.

**Why the new one failed.** Claude Sonnet 5.6 belongs to a group that thinks adaptively when the field is absent, accepts `"adaptive"`, and returns a 400 error for both `"enabled"` and `"disabled"`. The others are Fable 5.2, Mythos 5.2, Opus 5.6, Opus 5.5, Sonnet 5.5, Fable 5.1, Mythos 5.1, Fable 5 and Mythos 5.

**Fix.** The team deleted the `thinking` field. On a model that thinks by default, omitting it matches sending `{"type": "adaptive"}`, in behavior and in caching alike.

**Follow-up actions.**

1. Before any model change, read `capabilities.thinking.types` from the Models API and check each key by itself.
2. Still send a test request, because a supported type can be rejected for another reason, such as the effort level.
3. Search other jobs for `"enabled"`. Extended thinking is deprecated, and `"adaptive"` is the type to use wherever a model accepts both.